While tidying an inherited shell script that uploads a zipped plugin collection for checking, Aisha finds a header she suspects is optional: `anthropic-beta: ce-plugins-2026-09-01`. It is the script's only Anthropic header apart from the credential, and she wants to know whether deleting it is safe.

The script calls Validate Plugin Marketplace Archive in the Plugins API. This endpoint accepts the beta header but does not require it. A request that omits it must send `anthropic-version`, so Aisha should add that header when she removes the other:

```bash
curl https://api.anthropic.com/v1/organizations/plugin_marketplaces/validate_archive \
    -H 'Content-Type: multipart/form-data' \
    -H 'anthropic-version: 2026-10-21' \
    -H "Authorization: Bearer $ANTHROPIC_API_KEY" \
    -F 'archive=@/path/to/archive'
```

Only Claude Enterprise organizations can call the Plugins API. It is not available to Claude Platform (Claude Console) organizations or to organizations with HIPAA readiness enabled.